**Borrowed commands from a GKE team**

A university library runs a cataloging agent on its own Kubernetes cluster, which isn't GKE. A friend at another institution shared GKE commands for stopping a stuck sandbox, and the librarian-developer asks whether they apply unchanged.

The lookup differs. For self-hosted Claude Managed Agents on Kubernetes other than GKE, the search starts from `sandboxclaims` and reads `status.sandbox.name`. Delete only the pod, because the `/workspace` volume goes with the `sandboxclaim` and `sandbox` objects. Pause the session's agent, then run:

```bash
SANDBOX=$(kubectl -n cma get sandboxclaims \
  -l anthropic.com/session-id=sesn_local_011CZkZAtmR3yMPDzynEDxu7 \
  -o jsonpath='{.items[*].status.sandbox.name}')
POD=$(kubectl -n cma get sandbox "${SANDBOX:?}" \
  -o jsonpath='{.metadata.annotations.agents\.x-k8s\.io/pod-name}')
kubectl -n cma delete pod "${POD:-${SANDBOX:?}}" --grace-period=1
```

Substitute your own session ID. The middle command reads the sandbox's `agents.x-k8s.io/pod-name` annotation, which gives the pod's name where it differs from the sandbox's. Don't add `--force`; it hides the pod without stopping it.